Three pages for the teacher and two pages per student worksheet are the maximum lengths for a differentiated math lesson. The larger allowance goes to the single differentiation plan, which addresses every tier in one document, and the smaller applies separately to the Below, At and Above worksheets. Both caps come from the math reference file of `k12-lesson-differentiation`, a skill in Anthropic's k12-teacher-skills repository.